On two cloud platforms, Claude Platform on AWS and Claude Models on Google Cloud (Anthropic managed), `workspace_id` in the Anthropic Terraform provider block names the workspace where the provider acts. It is used in place of `organization_id`. Create the workspace before running `terraform plan`, because it must already exist. The argument selects a workspace without determining access: what your cloud credentials can reach is set by your cloud's IAM.